**Q: Beginner question. The environment for a Claude Managed Agent can be `cloud` or `self_hosted`, and I don't know which applies to me. My agent needs a proprietary build tool that only exists on our machines.**

Your case points to `self_hosted`. In a `cloud` environment, Anthropic provisions a sandboxed container per session and the agent's tools execute there. In a `self_hosted` environment, the tools execute on your own worker.

Three signals favor `self_hosted`:

- The tools must run on your own infrastructure.
- Secrets can't leave that infrastructure.
- The job needs binaries or data that the cloud container won't have.

A build tool found only on your machines matches the third signal. When none of the three applies, `cloud` is the choice.